**Q: `multiagent` is null on the agent I just created. Did something break?**

Nothing broke. On a Managed Agents agent object, `multiagent` holds the multiagent orchestration configuration, and null means that the agent is single-threaded. When the field has a value, its `type` tells you which of two shapes you have. `"coordinator"` is a coordinator topology with a concrete roster in `agents`. `"multiagent_20261001"` is a configuration with three members, `advisor`, `subagents` and `workflows`, each enabled or disabled separately.

Code that reads the response of the Claude API's `POST /v1/agents` endpoint (beta, sent with `managed-agents-2026-04-01` in the `anthropic-beta` header) should handle all three cases: null, `"coordinator"` and `"multiagent_20261001"`.